Adding a repository during setup of Claude Code's PR Steward can be refused when your GitHub account lacks push rights to it. There are two ways forward: connect a GitHub account that is able to push, or hand the step to an Owner or Claude Ship admin who can push. On the **Claude Ship** page, this problem appears as a message that your account "cannot push to that repository", or that adding it "needs write access".